# Comparing a Skill's Three Resource Directories

A skill is a package that extends Claude's capabilities, built around a required `SKILL.md` file. The skill-creator guide, preserved in the plugin-dev plugin of anthropics/claude-plugins-official, describes three optional directories beside that file. They differ in what they hold and in how they relate to Claude's context window.

| Directory | Contents | Relation to context |
|---|---|---|
| `scripts/` | Executable code (Python, Bash, etc.) | May be executed without being loaded |
| `references/` | Documentation that informs Claude's process and thinking | Loaded as needed |
| `assets/` | Files used within Claude's output | Not intended to be loaded |

**Scripts** belong in a skill when the same code keeps being rewritten or when a task needs deterministic reliability. The guide's example is `scripts/rotate_pdf.py`, used for PDF rotation. Scripts are token efficient and deterministic, with one caveat: Claude may still need to read them for patching or environment-specific adjustments.

**References** cover database schemas, API documentation, domain knowledge, company policies and detailed workflow guides. Because these files are loaded only when Claude determines that they are needed, SKILL.md stays lean.

**Assets** include templates, images, icons, boilerplate code, fonts and sample documents that get copied or modified. The directory separates output resources from documentation, and it lets Claude use a file without loading it into context.

Together the three directories form the third level of progressive disclosure, the loading system that skills use to manage context. The guide lists the size of this level as unlimited, and the reason it gives concerns scripts: they can be executed without being read into the context window.